**New to Zoom Scribe here. If I copy the Node proxy from the Zoom plugin and don't tell it what language my recording is in, what settings get sent?**

The language falls back to `'en-US'`. In the Zoom plugin's Fast Mode Node Example, the proxy builds a transcription `config` object with three fields before calling Zoom Scribe. `language` comes from the incoming request body when the caller supplies it, and defaults to `'en-US'` otherwise. The other two are hard-coded: `word_time_offsets` is `true` and `channel_separation` is `false`.

```js
const config = {
  language: req.body.language || 'en-US',
  word_time_offsets: true,
  channel_separation: false,
};
```

The same `config` is sent for both file uploads and URL submissions.